An operator running many agent sessions may want an alert when one uses up its budget and another alert when one terminates. Claude Managed Agents (beta) has a webhook for each case. Reaching a budget is reported by `session.budget_reached`, and termination is reported by `session.status_terminated`. A budget's amount is expressed in cents, so "500" means $5.